# Questions about Claude Tag access when one Grid workspace is paired

These answers apply to a Slack Enterprise Grid in which a single workspace has been paired with Claude Tag using its `workspace_` code, the pairing code that covers only the workspace where `@Claude connect` was sent.

**Whose settings and billing apply?**
Those of the Claude organization the workspace is paired with. The pairing determines both for that workspace's channels.

**Do members need a Claude account?**
No. By default, members of the paired workspace can use Claude with or without one, in channels belonging to that workspace alone. A person who is also a member of other Grid workspaces is included.

**Can someone from an unpaired workspace use Claude under our organization?**
Yes, under certain conditions, in a channel shared with your workspace. To keep Claude to people in your Claude organization, restrict who can use Claude.

**How do we stop @-mention replies in one channel?**
Where per-channel controls are available, as on Claude's Enterprise plan, open the channel's page in Claude Tag admin settings and turn off **Enable Claude Tag in this channel** at the top of the **General** tab. A workspace's page has the matching **Enable Claude Tag in this workspace** switch in the same place.

**Does that also end direct messages?**
One-to-one direct messages from members who have connected a Claude account carry on when either switch is off. **Enable Claude Tag in Slack**, at the top of `claude.ai/admin-settings/claude-tag`, reaches further: turning it off stops direct messages and every channel.